A finance manager cares only about two columns in a contract grid, the liability cap and the expiration date. She assumes exact wording is required just for columns that display clause language, and that a figure or a date can rest on a loose summary.

The tabular-review skill in the corporate-legal plugin of Anthropic's claude-for-legal repository applies one rule to both. `verbatim`-typed columns return an exact quote as their value. Every other type also captures a companion quote that supports the answer, and the rule covers the quotes attached to `classify`, `date`, `duration`, `currency`, `number` and `free` cells. The supporting quote carries the same verbatim obligation as the cell value. Her `currency` cap and `date` expiration therefore each need a character-for-character copy of the contract text behind them before being marked `answered`.